# Troubleshooting: a 400 error when turning thinking off

**Symptom.** A Claude API request that tries to switch off thinking, the reasoning a model does before it answers, fails with HTTP 400 after a change of model or effort level.

**Cause.** Each recent Opus and Sonnet model has its own rule for turning thinking off, and on some models the rule depends on `effort`. Find the model in use below.

**Claude Opus 5.** Thinking is on by default: leaving out `thinking` runs adaptive thinking, the same as sending `{type: "adaptive"}`. This setting is accepted only at effort `high` or lower:

```json
"thinking": {"type": "disabled"}
```

Combined with `xhigh` or `max`, it returns a 400. Lower the effort or leave thinking on. With thinking on, Claude Opus 5 never returns raw thinking tokens.

**Claude Opus 5.5.** Thinking can't be disabled at any level. Effort is the only control, and it defaults to `medium`. Remove the `disabled` setting and tune effort. This is one of four breaking changes from Claude Opus 5, so if a 400 persists, check whether the request forces `tool_choice`, which Claude Opus 5.5 also rejects.

**Claude Sonnet 5.5.** The `disabled` type returns a 400, but another type turns thinking off. Send it with effort at `high` or below:

```json
"thinking": {"type": "between_tools"}
```

**Claude Sonnet 5.6.** The Claude Sonnet 5.5 approach stops working here. The current Sonnet answers `between_tools` with a 400, and thinking can't be turned off. Delete the setting. Its default effort is `medium`, where Claude Sonnet 5.5 defaulted to `high`, so requests that never set effort now run one level lower.